Inventory data is among the account data that can be reached from Claude without exporting a file. The tool named for inventory values is `get_inventory_values`, and the one named for FBA inventory health status is `get_fba_inventory_health_status`. Both are inventory tools of the Helium 10 plugin on the Claude marketplace, which supports active Helium 10 Diamond plans and no lower tier.